**Q: My sense is that RICE scoring suits a long backlog but struggles with big strategic bets. Does the roadmap-update skill agree?**

Yes, on both points. RICE is a prioritization score calculated as (Reach x Impact x Confidence) / Effort, and the roadmap-update skill in the Product Management plugin (GitHub repository anthropics/knowledge-work-plugins) recommends it when you need a quantitative, defensible prioritization. The skill also calls RICE good for comparing a large backlog of initiatives.

The limit it names matches yours: RICE is less good for strategic bets where impact is hard to estimate. Impact is one of the three multiplied terms in the formula, so the score depends directly on that estimate.